**Does a custom tool have to live in the worker? I'd like to handle ours from a client application instead.**

Either works. In a Claude Managed Agents (beta) session on a self-hosted sandbox, a custom tool can be served by a worker or by a client. What matters is that one of them does serve it. If you take the tool out of the worker and no client picks it up, the agent's call to it never returns, and the session sits `idle` with stop reason `requires_action`. Should you see that state after moving the tool, confirm that the client really serves it. Keep in mind that a call awaiting your tool confirmation shows the same status and stop reason.